Every so often Claude Code asks its users "How is Claude doing?", and Felix, who reports on tool satisfaction for his department, would like to chart the answers. Until now he has run his own quarterly poll.

The answers are available in Claude Code's OpenTelemetry event `claude_code.feedback_survey`, which is logged when a session quality survey is shown or answered. `survey_type` says which survey produced the event, and the value `"session"` is the "How is Claude doing?" rating prompt. `response` holds the user's selection on `responded` events.

In his telemetry backend, Felix keeps events where `survey_type` is `"session"` and `event_type` is `"responded"`, then counts them by `response`. Both filters matter. The first isolates the rating prompt from any other survey, and the second leaves out events such as `"appeared"`, which mark a survey being shown rather than answered.